`analyze_multiome` in the scvi-tools skill's MultiVI reference (bio-research plugin) picks highly variable genes by one of two routes, depending on `batch_key`. Given a batch key, it uses the `seurat_v3` flavor on the counts layer. Without one, it normalizes totals to `1e4`, log-transforms, selects the genes, and then puts the counts back into `adata_rna.X`.

```python
if batch_key:
    sc.pp.highly_variable_genes(
        adata_rna, n_top_genes=n_top_genes,
        flavor="seurat_v3", layer="counts", batch_key=batch_key
    )
else:
    sc.pp.normalize_total(adata_rna, target_sum=1e4)
    sc.pp.log1p(adata_rna)
    sc.pp.highly_variable_genes(adata_rna, n_top_genes=n_top_genes)
    adata_rna.X = adata_rna.layers["counts"].copy()
```